The original memory store stays untouched when a dream runs with default settings in the Claude API's research-preview Dreams API, since the reorganized version lands in a fresh store. A dream here is the asynchronous job that reads a store and past sessions. To have the job write its reorganized result back into the very store it read, set `output_behavior` to `update_existing`.